A product manager building a tool for research firms must choose which AI model to build on and wants to see how a comparable team reasoned about it. Quillit, Civicom's qualitative research product, selected Claude after extensive evaluation, and Anthropic's case study gives two main reasons. The first was that Anthropic's emphasis on data ethics and governance aligned with the strict content analysis requirements of Quillit's clients. The second was that Claude's benchmark performance on multi-task learning and its reasoning capabilities proved superior for Quillit's use cases. The case study frames that second point in terms of Quillit's own needs and does not name the model version evaluated.